**Briefing: how the Zoom Clips API is organized**

The Clips reference in the partner-built Zoom plugin for Claude counts 13 endpoint operations, 11 path templates and 7 tags for the Zoom Clips API. A tag is the label under which related operations are grouped.

| Tag | Operations |
|---|---|
| Clips | 3 |
| Collaborator | 1 |
| Comment | 2 |
| Download | 1 |
| Single | 1 |
| Transfer | 2 |
| Upload | 3 |

Operations outnumber path templates because two paths, `/clips/{clipId}` and `/clips/{clipId}/collaborators`, each accept both GET and DELETE.

Some tag names say plainly what they contain. Download holds `GET /clips/{clipId}/download`, which downloads a clip under the operation ID `downloadClip`. Single is less obvious: its one operation is `DELETE /clips/{clipId}`, ID `DeleteClip`, which deletes a clip as a soft delete.

Upload is tied with Clips as the largest tag, and all three of its operations use POST. A clip file is uploaded through `POST /clips/files` (`UploadClipFile`). Clip multipart files are uploaded through `POST /clips/files/multipart` (`UploadIqMultipartClipFile`). Initiating and completing the multipart file upload for a clip are both handled by `POST /clips/files/multipart/upload_events`.